**When no reasoning shows up in a demo**

Rehearsing for a coding workshop, Luis runs a tiny example meant to show students how Claude reasons before calling a tool. He set a low effort to keep things light, and the response contains no reasoning block at all. He suspects a bug in his script.

The cause may simply be adaptive thinking on Claude Sonnet 5.5: at lower effort, the model may skip thinking completely for easy requests. Raising `effort`, the `output_config` value that sets how hard Claude thinks, addresses this. The Claude Cookbook notebook on extended thinking with tool use picks `xhigh`, which makes its small examples reliably produce thinking blocks to inspect. Luis does likewise in the Anthropic Python SDK:

```python
thinking={"type": "adaptive", "display": "summarized"},
output_config={"effort": "xhigh"},
```

The `"summarized"` display gives his students readable text in those blocks instead of the empty default.